AI Fluency for Scientists (beta), on Claude Academy, opens with preparation. Before giving an AI their work, learners plan how they will collaborate with it and set rules for which data they are comfortable sharing. They then learn what context an AI needs and how to make that context persist between sessions, since AIs tend to answer generically without it. These early sections also supply five experiments to try and seven habits that apply to any AI tool.